**My deal lead only wants the consent list, as a CSV. I think the integration-management skill in the corporate-legal plugin can export just one part of its tracker rather than all of it. Can it?**

It can. In the integration-management skill from Anthropic's anthropics/claude-for-legal repository, the `--export` mode takes two options. `--format` is either `csv` or `table`, and `--section` is one of `all`, `consents`, `contracts` or `workplan`. The skill also accepts `--deal [code]` to say which deal you mean. For a consents-only CSV, combine them like this, replacing `[code]` with your deal code:

```
/corporate-legal:integration-management --export --format csv --section consents --deal [code]
```

Choosing `--section all` covers the whole tracker, and `--format table` gives a table in place of CSV.